`useZoom` is a hook exported by the `@zoom/meetingsdk-react-native` package. It appears in the React Native Meeting SDK "start meeting" example of the Zoom partner-built plugin, which lives in Anthropic's knowledge-work-plugins GitHub repository. Calling the hook returns an instance, and the example then awaits that instance's `startMeeting` method with three fields: `userName`, `meetingNumber` and `zoomAccessToken`.

```tsx
import { useZoom } from '@zoom/meetingsdk-react-native';

const zoom = useZoom();

await zoom.startMeeting({
  userName: 'host-name',
  meetingNumber: '123456789',
  zoomAccessToken: '<ZAK>',
});
```

All three values in this snippet are placeholders.